**I exported a token, but requests still use the old key**

*I added `ANTHROPIC_AUTH_TOKEN` to our container and figured it would take over from `ANTHROPIC_API_KEY`. There's also a new warning in the logs. We pass no credential in code.*

The key wins. An Anthropic SDK client for Claude API version `2026-10-21` holds one credential, and when both variables are set and your code passes none, it authenticates with `ANTHROPIC_API_KEY`. The token goes unused.

The Python `anthropic` v2 and TypeScript `@anthropic-ai/sdk` v1 clients log a warning for this situation, once only, so it is easy to miss.

To use the token, either unset `ANTHROPIC_API_KEY` or pass the token in code as `auth_token` (Python) or `authToken` (TypeScript), which makes it the client's only credential.